**A tight output cap and an empty activity line**

An HVAC company's dispatch agent looks up technicians, checks calendars, and books visits. Its developer sized the output cap to fit a short confirmation and showed the model's between-step remarks to dispatchers as a live activity line. The code ran on Claude Sonnet 5.5 with thinking off and is moving to Claude Sonnet 5.6.

Both choices need another look, and the API raises no error for either. Claude Sonnet 5.6 always uses adaptive thinking, and thinking counts toward `max_tokens` (`maxTokens` in Java and PHP, `MaxTokens` in C# and Go). A cap measured against the confirmation alone now has to cover the model's thinking too.

The activity line depends on the progress updates that the model gives between tool calls. On Claude Sonnet 5.6 these come back empty by default, so the display can't assume that they contain text.